# Briefing: what to have ready before running sentry-autofix

sentry-autofix, in the anthropics/claude-quickstarts repository, uses a Claude Managed Agents session to fix a Sentry error and open a pull request. Its requirements fall into three groups.

**Local tools and Anthropic access.** Install Node 22.9 or later, `jq`, and version 1.34 or later of the `ant` CLI (`brew install anthropics/tap/ant`). Claude Code is needed for the guided setup. Authenticate either by running `ant auth login` once or by putting an API key from platform.claude.com in `.env` as `ANTHROPIC_API_KEY`.

**Sentry.** An organization is required. Seer, which supplies root cause analysis, is a paid add-on; an agent without it relies on the stack trace alone and notes this in its pull request.

**GitHub.** The repository's default branch must have a ruleset that requires a pull request. Create a fine-grained token limited to that one repository, set Contents and Pull requests to read and write, and leave its Workflows permission off. Reviewing and merging remain a person's job. The pull request names the issue by its short ID, as in `Fixes SHOP-1A`, and Sentry resolves the issue once a release contains the merge commit.

With these in place, start the guided setup:

```bash
cd managed-agents/sentry-autofix
./start.sh
```

The script installs or updates Sentry's Agent Plugin for Claude Code at project scope, which `.claude/settings.json` records, and then launches Claude with the walkthrough in `CLAUDE.md`. Because the plugin gives that conversation an authenticated Sentry MCP connection, Claude can list your organizations and projects for you to pick from, and later look up the demo issue's short ID.